**A Conversation About a Thermostat Handler**

Two engineers are building a home assistant on the Claude API. Claude can call their `set_thermostat` tool, and a TypeScript function in their application carries out each call.

**Junior:** The tool has a JSON Schema for its inputs. Can my handler send the value straight to the device?

**Senior:** No. Always validate tool inputs before execution. The order matters, because the check has to come ahead of the action. Here is my version, where `device` is our own thermostat client:

```typescript
async function setThermostat(input: { celsius?: unknown }): Promise<string> {
  const c = input.celsius;
  if (typeof c !== "number" || c < 10 || c > 30) {
    return "Error: celsius must be a number from 10 to 30. Nothing was changed.";
  }
  try {
    await device.setTarget(c);
    return `Target set to ${c} celsius.`;
  } catch {
    return "Error: the thermostat did not respond. The target is unchanged.";
  }
}
```

**Junior:** Why write whole sentences for the failures? The word "failed" is shorter.

**Senior:** Because that string goes back to Claude, and the purpose of an informative error message is to let Claude adapt. The first message names the accepted range. The second says that the device was the problem. A bare "failed" hides which of the two happened.

**Junior:** And the `try` block?

**Senior:** It handles the error gracefully. The handler catches the fault and reports it clearly to Claude, where an uncaught exception would report nothing.

**Junior:** So for the code that runs a tool, I have two things to remember.

**Senior:** Yes. Among the practices for effective tool use, two concern execution: validate the inputs every time before running, and handle errors gracefully with messages informative enough for Claude to adjust.